Overnight restocking reports for a chain of garden centers come from deployments tied to an agent the team has outgrown. The developer wants those same deployments to run a rewritten agent, and he wants the old agent gone afterward.

Order matters, because the Anthropic Terraform provider's plan doesn't show that destroying or replacing an agent permanently archives all of its deployments. He splits the work across two applies.

**First apply**

1. Add a resource block for the rewritten agent.
2. Change each deployment's `agent` argument to point at it. Where that argument sets `version`, update the version as well.
3. Turn off deletion protection on the old agent with `deletion_protection = false`, then apply.

**Second apply**

Once the first apply has succeeded, delete the old agent's resource block and apply again. Merging the two would archive the deployments, since Terraform destroys the old agent first by default.